On Monday morning, every member of a publisher's marketing team reports being shut out of the company's Claude workspace. The editors and the finance staff have no trouble. The only recent change is that someone relabelled the marketing team's group in the company's login directory on Friday.

That relabelling is the likely cause. In a Claude Enterprise organization that provisions users through SCIM, groups in the identity provider (IdP) are mapped to groups configured in Claude.ai. When an IdP group name stops matching the configured name, everyone in that group loses access to the organization, and access stays lost until the group mappings are updated.

To fix it, the administrator goes to Organization settings → Organization and access → User provisioning → SCIM directory sync, chooses Sync to re-sync the renamed group, and updates the mappings so that the names match again.